**My connector is declared in `.mcp.json`, so the ai-governance-legal setup interview will give it a check mark, right?**

Not on that basis alone. When probing integrations, the cold-start-interview skill in Anthropic's claude-for-legal repository tells Claude to report ✓ only if an MCP tool call actually succeeded. A connector that is configured but untested should be marked ⚪, with a one-line how-to for confirming it. The skill forbids reporting ✓ from `.mcp.json` declarations alone, and it gives its reason: doing so "misleads users into thinking something is wired up when it isn't."